**Why doesn't `commits_by_claude_code` match a developer's total in `git log`?**

Because it isn't a count of everything that developer committed. In the Claude Code Analytics API, `core_metrics.commits_by_claude_code` is the number of git commits created through Claude Code's commit functionality. Its sibling, `core_metrics.pull_requests_by_claude_code`, is defined the same way: pull requests created through Claude Code's PR functionality.

```json
"core_metrics": {
  "commits_by_claude_code": 12,
  "pull_requests_by_claude_code": 2
}
```

In this shortened example, 12 commits and 2 pull requests were made through Claude Code. When comparing with your repository history, remember also that each record covers one UTC day and one combination of dimension values, so total all of the developer's records for that date.